**Direct registration of a Claude Code self-hosted runner**

Direct registration means that a Claude Code self-hosted runner registers with Anthropic without using the self-hosted Agent Proxy. Two kinds of traffic skip the proxy in this mode: the runner's registration and the runner's own calls to Anthropic. The sessions on that runner keep going through the Agent Proxy, but the tokens they hold also work without it.